**Q: Twenty-five charts or more seems like a lot for a single research report. Why does the initiating-coverage skill ask for so many?**

The number follows from how the report gets assembled. In the initiating-coverage skill from Anthropic's anthropics/financial-services repository, Task 4 (Chart Generation) specifies 25 required charts plus 10 optional ones, which gives the range of 25-35. Task 5 (Report Assembly) then embeds all of the charts created throughout the report. According to the skill's instructions, the report requires dense visual content, at 1 chart every 200-300 words. Task 4 therefore calls for comprehensive chart coverage so that Task 5 has enough material to meet that density.